**Design note: refusal handling for a coding assistant on the Claude API**

*Context.* The assistant sends requests to `claude-opus-5-5` with `speed: "fast"`, which asks for fast mode. We want a refused request, meaning one that the model declines, to get a second try on another model.

*Option A: a retry we write.* Our code spots the refusal, resends the request to a second model, and leaves the rest of the conversation on that model. Claude Platform publishes an example of this approach, titled "Retrying a refused request on another model". For a standard-speed retry we would delete `speed`.

*Option B: client-side fallback.* The Python SDK's middleware performs the retry. This client sends a refused fast mode request to Claude Opus 4.8 at standard speed:

```python
from anthropic import Anthropic, BetaRefusalFallbackMiddleware

client = Anthropic(
    middleware=[
        BetaRefusalFallbackMiddleware([{"model": "claude-opus-4-8", "speed": None}]),
    ],
)
```

The `None` removes `speed` from the retry. An entry that omitted it would retry at `"fast"`, which returns a 400 error on a model with no fast mode.

*Reading to do for either option.* A refusal has a category, and the category has several possible values. The "Refusal categories" reference explains the meaning of every value, says which models return it, and recommends how to handle it, so we should review it before deciding how we respond to each kind. We should also confirm our second model against "Fallback models", the page that says which models can pick up a refused request and which parts of the request need to change.